The `ripgrep` scan that Anthropic Sandbox Runtime (srt) runs on Linux to find mandatory deny paths ignores `.gitignore` and `.ignore`, so those files hide nothing from it. A directory of the user's own that the scan cannot read is denied whole. A dangerous directory other than a repository's hooks is noticed only when it holds a file directly, so below the working directory an empty or not-yet-existing one can be filled. A repository without a `hooks` directory gets an empty file in that place while a command runs, which prevents rerunning `git init` there and installing a hook.